# Code review: prompt and display hooks in a TypeScript agent

The pull request uses the TypeScript Claude Agent SDK. Its description lists three goals: add context to prompts, react every time a skill is used, and reformat assistant text. Hooks, the callbacks that the SDK runs on agent events, are passed in the options of `query()`:

```typescript
import { query, HookCallback } from "@anthropic-ai/claude-agent-sdk";

const myCallback: HookCallback = async (input, toolUseID, { signal }) => {
  console.log(input);
  return {};
};

for await (const message of query({
  prompt: "Your prompt",
  options: {
    hooks: {
      UserPromptSubmit: [{ hooks: [myCallback] }],
      UserPromptExpansion: [{ hooks: [myCallback] }],
      MessageDisplay: [{ hooks: [myCallback] }]
    }
  }
})) {
  console.log(message);
}
```

**Registration: approved.** The shape is right. A filtered tool hook would look like `PreToolUse: [{ matcher: "Bash", hooks: [myCallback] }]` in the same object.

**`UserPromptSubmit`: adjust the assumption.** The event can inject additional context into prompts, as intended. It fires for any submitted prompt, though, and that includes a turn that Claude Code starts on its own. The callback shouldn't treat every invocation as something a person typed.

**`UserPromptExpansion`: doesn't meet the goal.** It fires when a user-typed command or an MCP prompt expands into a prompt, before the prompt reaches Claude. That allows blocking direct invocation of a command, or adding context when a skill is typed. When Claude invokes a skill itself, the event doesn't fire, so "every time a skill is used" isn't covered.

**`MessageDisplay`: approved, with a note.** It fires once per completed assistant message that has text, and it receives the full text. Reformatting changes what is displayed and leaves the transcript as it was.

**Portability.** Of these three events, only `UserPromptSubmit` exists in the Python SDK.